`RespondToAccountComplianceReviewCase` is the IAM action that authorizes `POST /v1/compliance/review/cases/{id}/respond`, the route for answering a compliance review case on Claude Platform on AWS. Reading cases is granted separately, by `RevealAccountComplianceReviewCases`. That one action serves two routes: the case list at `GET /v1/compliance/review/cases` and an individual case at `GET /v1/compliance/review/cases/{id}`. Both actions use the prefix `aws-external-anthropic` and are CloudTrail Management events.